**Claude and the exact current time**

Claude, when it has no tool to consult, might know the current date but does not know the exact time. The Claude Academy course "Claude with Google Cloud's Vertex AI" lists this as the first of three limitations that stand in the way of its reminder project. Even the date is described only as something Claude might know. The course closes the gap with a custom tool, built by the developer, that supplies both the current date and the exact time.